**How Claude authenticates**

**How Claude authenticates** is a step in Claude Tag's **Add a connector** dialog that appears for services offering a sign-in as well as a key, Amplitude being one example. **Paste an API key** is selected at first. The admin can keep it or switch to the sign-in option, such as **Sign in to Amplitude as Claude**, then click **Continue to** the service. With sign-in chosen, the connect form has a button such as **Sign in with Amplitude**, and the admin signs in using an account made for Claude.